A manufacturing company sends model requests through a gateway that staff sign in to, and its sign-in flow in the Enterprise Admin Console is set to `broker`. Ingrid, the administrator, is ready to let developers sign in from Claude Code and is about to turn on **Allow sign-in from Claude Code in terminals and IDEs** on its own.

Her setup calls for another route. When the sign-in flow of a gateway or an Amazon Bedrock proxy is `broker`, the administrator takes the last step of the procedure "Allow browser sign-in where your gateway uses the Entra broker" instead. That step, **Turn on both switches**, can be done for a group or for everyone. Ingrid can therefore still begin with a pilot group and extend it to the whole organization later.